**Q: We want every Zoom recording copied to our archive the same way each time. Since we already use Claude, I assume the Zoom plugin wants us to run that through MCP. Correct?**

No. The Recording & Transcription guide in the partner-built Zoom plugin, in Anthropic's knowledge-work-plugins repository, says: "For deterministic archival pipelines, keep REST API + webhooks as the primary route." An archive that must behave the same way every time is that kind of pipeline, so it should receive webhook events and download files through Zoom's REST API.

The guide recommends `zoom-mcp` for a different job: an AI agent retrieving meeting summaries or transcripts through tool discovery. The choice depends on whether a fixed pipeline or an agent does the retrieving.